**Claude Code: `Microphone access is denied`. Fix?**

Your terminal needs microphone permission from the operating system before voice dictation can record.

- **macOS:** open System Settings → Privacy & Security → Microphone and enable the terminal app you run Claude Code in.
- **Windows:** open Settings → Privacy & security → Microphone and turn on microphone access for desktop apps.

On either system, run `/voice` again after granting the permission. If your terminal doesn't appear in the macOS Microphone list, there is no toggle to enable, and you'll need to reset the terminal's microphone permission state so the next `/voice` run brings up a fresh macOS prompt.